**The order of client calls in a Claude Managed Agents session**

A client that drives a Managed Agents session performs a short sequence of calls, and two steps in that sequence are easy to get wrong. The examples use the TypeScript SDK, where these calls live under `client.beta`; other languages follow the same shape.

Input files come first. The client uploads the file, then lists it under `resources` when it creates the session. Each file resource names the uploaded file and a `mount_path`, which has to be absolute.

```ts
const uploaded = await client.beta.files.upload({ file })
const session = await client.beta.sessions.create({
  /* ... */
  resources: [{ type: 'file', file_id: uploaded.id, mount_path: '/data.csv' }],
})
```

Next, the client starts listening, and only afterwards does it give the agent work. The kickoff event is the first event the client sends, here a `user.message`. An agent can process that message and emit its earliest events before a late consumer is attached, and a client that sent first would miss them. Opening the stream ahead of the send removes that gap.

```ts
const stream = await client.beta.sessions.events.stream(session.id)
await client.beta.sessions.events.send(session.id, {
  events: [{ type: 'user.message', content: [{ type: 'text', text: 'Hello' }] }],
})
for await (const event of stream) { /* ... */ }
```

The `for await` loop appears after the send, and that is correct: what matters is that `events.stream()` was called before `events.send()`.

Cleanup is the last step, and it is only partly automatic. Creating the session makes a session-scoped copy of the file, and that copy is garbage-collected along with the session. The original upload is not. It remains until the client calls `files.delete(uploaded.id)`.